A customer of Tomás's copywriting service has stopped paying, and Tomás has frozen the account until the matter is settled. He wants the customer's record with Anthropic to say so, and he wonders whether this alters anything Anthropic has approved for that customer.

In the Claude API, a user profile represents one end customer of a platform. `UserProfileExternalUserAccountStatus` is the status of that entity's account on the platform, as the platform states it. The values are `active`; `suspended`, when the platform has restricted the account and may restore it; and `blocked`, when the platform has barred it. A freeze that Tomás may lift matches `suspended`.

This status records the platform's decision only. The statuses that Anthropic itself reports for the profile, such as its status in a program, are Anthropic's decisions, and they do not change when Tomás changes the account status.